**Installing Nextflow with the nextflow-development skill**

Anthropic's bio-research plugin, kept in the GitHub repository anthropics/knowledge-work-plugins, packages MCP server integrations and analysis skills for life science researchers. One of those skills, nextflow-development, carries an installation reference at `bio-research/skills/nextflow-development/references/installation.md`. The reference has six parts: a quick install of Nextflow, Docker setup, Singularity setup for HPC (high-performance computing), the optional nf-core tools, verification of the installation, and common issues.

Nextflow, the program that runs the pipelines, comes first. The quick install fetches it, moves the resulting binary into the `bin` folder of the user's home directory, and adds that folder to PATH, the list of directories the shell searches for commands:

```bash
curl -s https://get.nextflow.io | bash
mv nextflow ~/bin/
export PATH="$HOME/bin:$PATH"
```

Two version checks follow. The reference states that Nextflow requires Java 11 or later, so it checks the Java version alongside Nextflow's own:

```bash
nextflow -version
java -version  # Requires 11+
```

When the Java version is wrong, the remedy is to point the JAVA_HOME environment variable at a Java 11 installation with `export JAVA_HOME=/path/to/java11`, where the path is a placeholder for the real location.

The version checks come at the end of the quick install, while a separate verification step runs an actual pipeline. That step launches the nf-core demo pipeline with the profile `test,docker`, sends the output to a directory named `test_demo`, and lists what is in it:

```bash
nextflow run nf-core/demo -profile test,docker --outdir test_demo
ls test_demo/
```